Drafting a revenue recognition contract with automated billing and recognition schedules is one of the accounting jobs that can be done from a Claude conversation. The contract tools for this work are `preview_contract_schedule`, `create_contract` and `get_contract_detail`. All three belong to DualEntry, the plugin on the Claude marketplace for DualEntry accounting data, and its listing names contract drafting among its capabilities.